The reliable knowledge cutoff of a Claude model is the date through which its knowledge is most extensive and reliable. For Claude Opus 5.5, that date is June 2026. Claude Opus 5.5 also has a separately listed training data cutoff, and it falls in the same month, June 2026, so the two values match on this model.